**Q: For safety I'm about to add `session.error) break ;;` to my `ant` loop over a Claude Managed Agents event stream. Good idea?**

Leave the `break` out. After a `session.error` event the session may retry, and a loop that has quit would miss whatever follows. Print the error and keep reading:

```sh
while IFS= read -r -u "$stream" event; do
  case $(jq -r .type <<<"$event") in
    session.status_idle|session.status_terminated) break ;;
    session.error) printf '\n[Error: %s]\n' "$(jq -r '.err // "unknown"' <<<"$event")" ;;
  esac
done
```

The `.err` field exists because the stream was opened with `err:error.message` in its `--transform` expression. When an error event carries no message, `// "unknown"` supplies a fallback and the output reads `[Error: unknown]`. The two status events remain the only ways out of the `case`. This loop needs `ant` 2.14.1 or later plus `jq`.